**Should we just wipe all tokens on the Claude Enterprise MCP tunnel that our Docker Compose hosts were wrongly configured for?**

That would be too broad. After correcting a tunnel domain or ID, the tokens to revoke on the wrong tunnel are the ones that your corrected install and its added hosts used there. Among those, keep any token that one of the wrong tunnel's installs still uses. For example, if your first host and two added hosts used tokens on that tunnel, collect the tokens from all three, then take off the list any that an install there still depends on. An Owner revokes what remains on the wrong tunnel's page, opened from **Organization settings > Tunnels** in claude.ai.